Get Plugin Marketplace is the Claude API endpoint that retrieves a single plugin marketplace by its ID. A plugin marketplace is a place where Plugins live. The request uses the GET method, and the ID of the wanted marketplace takes the place of `{marketplace_id}` at the end of the path:

```
GET /v1/organizations/plugin_marketplaces/{marketplace_id}
```